An esports organization is scoping two Claude builds. The first is a coaching chat where each player should stay in one thread through a whole tournament season. The second is an agent that takes a single instruction, "scout our next opponent," and follows it with a long run of tool calls. The lead asks whether either needs help managing history.

Both match the cases that threshold compaction serves best: multi-turn chats where users keep one chat going for a long period, and task-oriented prompts whose follow-up work, often tool use, might exceed the context window. The feature has the API summarize older context once input tokens hit a threshold. It is in beta on the Messages API; add `compact_20260112` to `context_management.edits` and send the header `compact-2026-01-12`.